A department administrator spent the week setting up colleagues in Claude for Government, then tried to ask Claude for help with a memo and found that she could not send anything. It seemed odd to her that the person in charge was the one locked out.

Her **Owner** role lets her manage the organization's users, seats, and settings, but it does not give her a seat by itself. Claude for Government grants administrative access and Claude usage separately, so an owner can hold full management rights while the **Account** tab shows "No seat assigned." To start sending messages she needs a seat like anyone else, and as an owner she can assign herself one under **Admin → Users**.